**`await_reply` in the Claude Code self-hosted test script**

`await_reply` is the bash function that the example end-to-end test for Claude Code self-hosted environments (public beta, Team and Enterprise plans) calls after each prompt. It takes a session ID and an expected sentinel phrase, then checks `$E2E_REPLY_DIR/<session_id>.txt` once per second. The runner's Stop hook writes that file when a turn completes. If the phrase hasn't appeared after 90 seconds, the script fails. Tune that timeout to your environment's cold-start time.

```bash
local expect="$2" f="$E2E_REPLY_DIR/$1.txt"
local deadline=$(($(date +%s) + 90))
# inside the loop, before the deadline check and sleep 1:
if [ -f "$f" ] && grep -qF -- "$expect" "$f"; then
  return
fi
```